**Getting pinged only when help is really needed**

Ravi teaches evening classes and leaves Claude Code background sessions working on his side project. He wants his phone to buzz when one cannot go on without him, but not each time one simply finishes.

The `state` field in `claude agents --json` (agent view, research preview) draws that line. `blocked` always means the session needs something from him before it can continue: a question it asked, a permission or sandbox decision, an error only he can clear such as an expired login, or its first prompt if he started it without one.

A session that finished its last turn and awaits the next instruction reads `done`, not `blocked`, whether or not its process is still alive. Ravi's alert filters on one value:

```bash
claude agents --json --all | jq '.[] | select(.state == "blocked") | .id'
```